A developer at a gym chain is building a Claude prompt that plans a day of eating for members who compete. She needs sample athletes to test with and does not want to dream up heights, weights and diets herself.

The meal plan example in Claude Academy's "Claude with Amazon Bedrock" course produces that test data with the `generate_dataset` method of its Python `PromptEvaluator` class:

```python
evaluator = PromptEvaluator(max_concurrent_tasks=5)

dataset = evaluator.generate_dataset(
    task_description="Write a compact, concise 1 day meal plan for a single athlete",
    prompt_inputs_spec={
        "height": "Athlete's height in cm",
        "weight": "Athlete's weight in kg",
        "goal": "Goal of the athlete",
        "restrictions": "Dietary restrictions of the athlete"
    },
    num_cases=3
)
```

`prompt_inputs_spec` maps each input name to a description of it, which is where the units appear: centimetres for height and kilograms for weight. `num_cases=3` requests three test cases. The course suggests starting with low concurrency, like 3, to avoid rate limit errors.